**`accumulate` in sync and async streams (Anthropic Java SDK)**

`accumulate` is the `MessageAccumulator` method that records one event of a Claude stream so that a full `Message` can be assembled. Its position depends on the streaming mode. A synchronous pipeline calls it through `Stream.peek()` on `streamResponse.stream()`. An asynchronous stream calls it within the lambda passed to `subscribe()`.

```java
// Synchronous
streamResponse.stream()
    .peek(messageAccumulator::accumulate)
    .forEach(event -> IO.println(event));

// Asynchronous
client.async().messages()
    .createStreaming(createParams)
    .subscribe(event -> messageAccumulator.accumulate(event))
    .onCompleteFuture()
    .join();
```